To verify a JWT signed by a customer's identity provider, a Claude connector's authorization server needs that issuer's signing keys, and the place to get them is the issuer's discovery document. The validation checks shouldn't vary from one issuer to another; each gets the same set. This guidance covers identity provider-issued assertions in Enterprise Managed Auth, the auto-connect feature of Claude's Team and Enterprise plans.